Option+arrow keys (Alt+arrow keys on Windows) move the layer you're on inside a Claude Design artboard. The result depends on how the layer is laid out. A freely placed layer moves one pixel per press, or 10 pixels with Shift. A layer that's part of a row, column, or grid swaps places with its neighbor instead: Up or Left moves it earlier, and Down or Right moves it later. The editor sends screen readers a short confirmation of the move.